**The `!` shell marker and `reach`**

A shell command marked with `!` in the text of a skill or command makes a non-`remote` Plugin version `privileged` in the Plugins API's `reach` field, because Claude Code can run such a command when it loads that text. Text that could turn into such a command once an argument or plugin option is filled in counts as well. Other Markdown files can count too, for example any file named `SKILL.md`, or every Markdown file if the server cannot tell which ones Claude Code would load. The API is Claude Enterprise only, excluding Claude Console and HIPAA-readiness organizations.